**Briefing: Going Live and Operating a Zoom Rivet Backend**

This briefing covers the later stages of a server built on Zoom Rivet, the JavaScript and TypeScript framework for Zoom integrations, as described by the `rivet-sdk` skill in the partner-built Zoom plugin for Claude.

**Going live.** After event handlers and API calls have been implemented, the server starts its receiver, or several receivers, and makes its webhook endpoint or endpoints available to Zoom. The path that the skill gives is `/zoom/events`.

**State and verification.** The next step has two parts. For OAuth workloads, tokens and state are persisted. The same step calls for enforcing signature verification.

**Ongoing operation.** The lifecycle ends with monitoring failures specific to each module, and with rotating secrets and version at the cadence of the changelog.

**Related scenarios.** Two of the skill's scenarios touch these same concerns. One is an orchestration layer for an ISV (independent software vendor), which combines tenant-aware token storage with per-module webhooks. Token storage is the subject of the persistence step, and webhooks are the subject of the going-live step. The other is a Video SDK telemetry backend, which draws on both the event stream and the API surfaces of Rivet's `videosdk` module.

For a quick check before launch or during a failure, the skill's own `RUNBOOK.md` provides a 5-minute preflight and debugging checklist.